Customers & Distribution is a part of the initiating-coverage skill's report template in Anthropic's anthropics/financial-services repository. Its Customer Base heading covers total customers, customer segments (Enterprise, Mid-Market and SMB, or small and medium-sized businesses), geographic breakdown, and case studies or testimonials. Its Go-to-Market Strategy heading covers sales channels such as direct or partner, sales cycle and CAC (customer acquisition cost), key partnerships for distribution, and marketing strategy.